**Warning people before their sign-in runs out**

Analysts at a market research agency complain that their login lapses mid-afternoon. The company's identity provider keeps a sign-in valid for eight hours, and Mei, the administrator, has been posting a daily chat reminder to log in again.

Claude Desktop on 3P (third-party mode) can give that reminder itself. The managed-configuration key `inferenceSessionLifetimeSec`, called "Sign-in session lifetime" in the app, holds the number of seconds the identity provider keeps a sign-in valid. The app shows a re-authenticate banner before that time is up.

The value is an integer of 1 or more, and the key is available since version 1.14271.0. Eight hours is 28,800 seconds, so Mei sets `inferenceSessionLifetimeSec` to `28800`. The key is in the Connection category and also works with the Admin Console.